**How `maxRetries` multiplies a timeout (Claude API PHP SDK)**

`maxRetries` affects total waiting time in the Claude API PHP SDK, because an attempt that times out gets retried. The wall-clock time can reach the timeout multiplied by (`maxRetries` + 1), with backoff, the pause between attempts, added on top. A 5-second Guzzle timeout combined with the default of 2 retries can thus take 15 seconds plus backoff. Once the attempts are used up, the call throws `Anthropic\Core\Exceptions\APIConnectionException`.